**Outline for an eval audit report, annotated**

This outline suits a report on an eval that is about to guide a choice of model, prompt or configuration for a Claude API application, or is about to be hillclimbed (improved against over repeated rounds).

**Part 1: The decision.** State in a line what the owner wants the eval to settle. This is the filter for everything below. Only the handful of findings that matter to that decision go in, since an exhaustive list of departures from a perfect eval buries the ones that count.

**Part 2: Findings that could make the numbers actively misleading.** These lead the report. The following questions locate them:

- Do infrastructure errors get scored as if they were failures?
- Is a missing answer conflated with a negative one?
- Can the ground truth be reached?
- Did a model under comparison supply the gold answers?
- Was the train/test split selected by score?
- Is the noise floor larger than the effect the owner hopes to see?
- Is the judge non-deterministic?

**Part 3: Findings that weaken results without flipping them.** Issues that only add noise or limit generality rank second and come after Part 2. The same filter applies, so many of them will be left out.

**Part 4: Standing suggestion.** One recommendation holds whether Parts 2 and 3 are full or empty: keep the eval alive as a suite that changes. Failure modes newly seen in production are added as cases, saturated items are made harder, and a judge that has drifted is re-calibrated.

Throughout, the tone is that of observations and suggestions, without preaching.